`workflow_run.status_ended` keeps arriving after an interrupt: in Claude Managed Agents (beta), a dynamic workflow run that ends following a `user.interrupt` still sends this event. The part that can go missing is the agent's turn on the run's ending notice, which might not come. A client has two options at that point. It can send a `user.message` to the agent, or it can read the run's `result` on its own.